**`OTEL_EXPORTER_OTLP_PROTOCOL` in Claude Code managed settings**

`OTEL_EXPORTER_OTLP_PROTOCOL` chooses the protocol (`grpc`, `http/json` or `http/protobuf`) that Claude Code's OpenTelemetry OTLP exporter uses for all telemetry signals. If an administrator sets it in managed settings, Claude Code v2.1.217 or later removes every per-signal protocol variable that a developer set, such as `OTEL_EXPORTER_OTLP_METRICS_PROTOCOL`.

```json
{
  "env": {
    "OTEL_EXPORTER_OTLP_PROTOCOL": "grpc"
  }
}
```

The removal takes place at startup and leaves a warning in the debug log. Sessions that export to the Enterprise Admin Console's collector fall outside this rule.